While offboarding a contractor at a design agency, an administrator asked the self-hosted Claude Managed Agents server for that person's recurring agent jobs. The response included jobs from the whole company, and she nearly archived them all.

The jobs are scheduled deployments, agents that run at set times. Listing one person's requires their subject, the value that identifies them in the identity provider, percent-encoded in the `created_by_ids[]` query parameter. The request must also send two betas: `managed-agents-2026-04-01` and `self-hosted-2026-12-01`. Unless both are sent, the server lists everyone's scheduled deployments. Before archiving anything, she checks that each result names the contractor as its creator.

The contractor also had the server API key, so the scheduled deployments created with that key need a review. Using `server` as the subject lists them. Their runs have an administrator's access and continue even after the key is replaced.